Hoping to add one new specialist to a library cataloging agent's background jobs, a developer sent an update naming only the newcomer. The previously listed specialist vanished.

In Claude Managed Agents (beta, header `managed-agents-2026-04-01`), an update that keeps the `multiagent_20261001` type does not merge lists: a `predefined_agents` list you send replaces the stored one. Send every agent that should remain:

```json
{
  "multiagent": {
    "type": "multiagent_20261001",
    "workflows": {
      "type": "enabled",
      "predefined_agents": [
        { "type": "agent", "id": "agent_01Lm4cV8yQ2tNs7XbKdR5h" },
        { "type": "agent", "id": "agent_01J8XkN5uT3vHpLqRfWdY2" }
      ]
    }
  }
}
```

Here `workflows` is the setting for dynamic workflows, the programs an agent writes to run many agents. Two related rules apply. Sending a setting with a different `type` replaces the stored setting, and any fields left out of it take their defaults. Each object in the update also needs its `type`. Amazon Bedrock doesn't offer `multiagent_20261001`.